# Questions about sensitive fields in Claude Code plugins

A Claude Code plugin declares the settings it prompts for under `userConfig` in its manifest. Adding `"sensitive": true` to a field masks the input and changes how the value is handled.

**Where does a sensitive value end up?**
In Claude Code's credential store. Only non-sensitive values are saved in the user's `settings.json`, where they sit under `pluginConfigs`.

**Can a sensitive field offer a fixed list of choices?**
No. `options` is valid only on a `string` field with neither `sensitive` nor `multiple` set. Such a field also needs one of its listed values as `default`, or else `required: true`, and every label must be plain text of 1 to 64 characters. Violating these rules keeps the plugin from loading, and `claude plugin validate`, run from your shell, reports whatever else it rejects. A plugin that uses `options` at all requires Claude Code v2.1.271 or later.

**How does a secret reach a channel's MCP server?**
A channel is a message bridge, such as one to a chat app, that is bound to one of the plugin's MCP servers. Declare the secret in the channel's `userConfig` and reference it in the server's `env`:

```json
{
  "mcpServers": {
    "telegram": {
      "command": "node",
      "args": ["${CLAUDE_PLUGIN_ROOT}/server.js"],
      "env": { "BOT_TOKEN": "${user_config.bot_token}" }
    }
  },
  "channels": [
    {
      "server": "telegram",
      "displayName": "Telegram",
      "userConfig": {
        "bot_token": {
          "type": "string",
          "title": "Bot token",
          "description": "Telegram bot token",
          "sensitive": true
        }
      }
    }
  ]
}
```

Here the key `bot_token` matches the reference `${user_config.bot_token}`, so the `telegram` server starts with the saved token in `BOT_TOKEN`.